Giving each agent its own access at an MCP server or gateway requires a value that tells the agents apart. For self-hosted Claude Managed Agents, that value is the agent's ID in the API, which arrives inside the short-lived JWT that the server sends with the agent's MCP calls. Write rules for every ID that should get through, and include subagents, which need rules for their own IDs. The claim to read the ID from is `agent_id`.